**`chat_cowork_unified`**

`chat_cowork_unified` is a `product` value in `GET /v1/organizations/analytics/user_cost_report`, the legacy Claude Enterprise per-user cost report. It stands for Chat and Cowork unified, which means Cowork's features inside claude.ai chat. When a member has it turned on, that member's chat and Cowork usage is reported under this value instead of `chat` or `cowork`. As a filter, the value is accepted only where Chat and Cowork unified is available.